The Failure Domains list in the Zoom plugin's macOS Lifecycle Workflow reference names four areas where a Zoom Meeting SDK integration on macOS can fail:

- Auth/signature mismatch.
- Join/start parameter mismatch.
- Delegate/controller ordering issues in custom UI mode.
- Feature-level permission or role mismatch.

The Zoom plugin is a Claude plugin kept under `partner-built/zoom-plugin` in Anthropic's `knowledge-work-plugins` repository.